Managed Agents handles PDFs with all Claude models on four platforms: the Claude API, Claude Platform on AWS, Claude Models on Google Cloud (Anthropic managed) and Amazon Bedrock. The first three list PDF support through Managed Agents as available with no condition attached. Amazon Bedrock adds one, which is that the PDF must come as a base64 source, meaning base64-encoded file data. On each of the four, the Messages API offers PDF support too.